The webhook subscriptions reference in the partner-built Zoom plugin (from Anthropic's knowledge-work-plugins GitHub repository) describes two methods for configuring Zoom event subscriptions, which deliver event notifications to your endpoint. The first is the Zoom Marketplace portal, which the reference marks as recommended for setup. The second is the Webhook Subscriptions API, offered for programmatic management of subscriptions.